**Beginner question: does creating a session in Claude Managed Agents also set up the agent and the place it runs, or do I need those first?**

You need them first. In Claude Managed Agents (beta), the agent and the environment are each created separately, and a session points to both by ID. The session is the instance of that agent within that environment, and it maintains the conversation history across multiple interactions. With both resources in hand, the Python SDK call takes their IDs through `agent` and `environment_id`:

```python
session = client.beta.sessions.create(
    agent=agent.id,
    environment_id=environment.id,
)
```

Both IDs are required. Here `agent` and `environment` are the objects you created earlier. This call only creates the session, and work begins once you send a user event. Expect to adapt the sample on Amazon Bedrock, where most session samples need changes.